**Can a workspace's encryption key be swapped or detached later?**

It can't. On Claude Platform, a workspace keeps the customer-managed encryption key (CMEK) it was given, with no way to replace it or take it off. And if that key gets deleted from Azure Key Vault, the data under its protection is beyond Anthropic's ability to recover. The point of no return is attaching the key to the workspace, done under **Encryption key** on the Claude Console's Data retention page.